If logging of Anthropic's views of your data turns on for a Claude Platform workspace at 09:00, recording has started by 11:00. That limit of 2 hours runs from the moment the feature turns on, for instance when you attach a customer-managed key to a workspace under Enterprise Frontier Safeguards or the Enterprise Data Controls beta. The startup window belongs to Access Transparency.